**Budgeting a slide deck exported to PDF: do I count text, images, or both?**

*New to the Claude API. Each slide is one PDF page.*

Count both, because every page carries two token costs. The extracted text typically takes 1,500–3,000 tokens per page, with content density deciding where a page lands. The page is also converted into an image, and that image uses at most 1,568 visual tokens. This ceiling is the same on every Claude model, since the API fits page images within the limits of the Standard resolution tier. Adding the upper ends gives 3,000 + 1,568 = 4,568 tokens per page, but only the 1,568 part is a maximum. The text range is a typical figure and your slides may fall outside it.